Positions `A` (last cache hit), `B` (last 1-hour `cache_control` block after `A`) and `C` (last `cache_control` block) define Claude's prompt cache billing for requests that mix lifetimes. If an earlier 1-hour breakpoint misses but the final 5-minute breakpoint hits, all three coincide at that hit, and the whole cached prefix is billed as a cache read with no writes. If no breakpoint hits, `A` is zero, tokens up to `B` are 1-hour writes, and tokens from `B` to `C` are 5-minute writes.